**Q: I'm building Base, Upside and Downside cases and don't know which assumptions to vary. Does Anthropic's 3-statement-model skill give a list?**

A: It names seven key drivers to sensitize, meaning to vary from one scenario to another. The 3-statement-model skill in the anthropics/financial-services GitHub repository lists them as revenue growth, gross margin, SG&A % (selling, general and administrative expense), DSO/DIO/DPO (days sales, days inventory and days payable outstanding), CapEx % (capital expenditure), interest rate and tax rate. The list accompanies the skill's instruction that Claude use a dropdown scenario toggle in the Assumptions tab, with CHOOSE or INDEX/MATCH formulas, for the Base, Upside and Downside cases.